The monthly Claude bill at a used-car marketplace is dominated by one job: writing a highlights paragraph for every vehicle that dealers uploaded that day. No shopper is waiting for these paragraphs, yet the backend sends them as ordinary Messages API calls and pays standard prices.

The Message Batches API on Claude Platform suits this job. It accepts many Messages API requests at once, processes them asynchronously, and bills all token usage at 50% of standard prices. The price of the discount is time: most batches complete within 1 hour, and the maximum is 24 hours. The dealer uploads can absorb that delay, while a chat window with a shopper on the other end could not.

In the TypeScript SDK, the developer collects the day's vehicles into one `requests` array, submits it with `client.messages.batches.create()`, and collects the paragraphs later with `client.messages.batches.results()`.